To trim its cloud bill, a pub-trivia question generator's owner proposes deleting an encryption key and re-registering the Anthropic alert receivers afterward if anything breaks. That fallback would not be available.

The receivers are organization webhook endpoints (beta on the Claude API), stored in the default workspace. If that workspace uses a customer-managed encryption key, an endpoint depends on the key once the key encrypts any of its values. Deleting the key from your key management service (KMS) makes every key-related failure permanent:

- Deliveries of all event types to dependent endpoints fail.
- Get and delete requests for dependent endpoints fail.
- List requests fail if any endpoint depends on the key.
- Create, update and replace-secret requests usually fail for all endpoints.

After the deletion, you can't create another endpoint. A temporary outage differs: endpoints stay enabled and deliveries resume once Anthropic can use the key, though events from the gap are lost.